Imagine a small team building an agent on Claude that wants to hand off as much of the implementation as it can. It would like someone else to host the agent loop, execute the agent's tools, and provide the runtime where all of that happens. Anthropic hosts exactly those three things for developers who choose Claude Managed Agents. Neither the Messages API nor the Claude Agent SDK shifts as much of the implementation onto Anthropic.